A desktop engineer manages Claude on several hundred workstations with a mix of app versions and installers. A colleague asks her what the vendor's side learns about those machines, and whether the values in the settings she pushes to devices are part of it.

The Claude for Government service records three things about each user's Claude Desktop setup: the app version, the operating system, and the installer type. It logs counts of them by organization so that Anthropic can see which organizations an update could affect. The settings she pushes form a configuration profile, and the service counts the names, not the values, of any configuration profile settings that the app reports. Her reply can be short: the service counts which reported settings are in use by name, and what she set them to is not part of that count.